**`<p:presentation>` element order in `pptxgenjs` decks**

`<p:presentation>` is an XML element in a deck whose children must never be reordered when `pptxgenjs` generated the file, according to Anthropic's `pptx` skill (anthropics/skills on GitHub). The library writes `<p:notesMasterIdLst>` right after `<p:sldIdLst>` and points both masters at one theme part. PowerPoint reads that arrangement without trouble, but moving the element makes the same deck unopenable.